**Short glossary: thinking and tools on the Claude Messages API**

**Thinking.** The reasoning that Claude does while it works on a request. Anthropic's cookbook recipes on thinking blocks and on thinking with tools both use adaptive thinking.

**Thinking block.** The part of Claude's output through which a developer reads the reasoning. Under adaptive thinking, that reasoning can be read, and it can also be streamed.

**Tool loop.** The exchange of requests and responses between an application and the Messages API when Claude uses a tool. In Anthropic's example "Reading the requests of a Messages API tool loop", a single tool call rests on two requests, each with its own response. The example goes through these one field at a time, which makes it useful to a developer who wants to see exactly what is sent and received.

**Passing thinking blocks back.** A duty of any application that uses adaptive thinking together with tools. The thinking blocks have to be returned to the API correctly. The number of tool calls does not change this: it holds for one call and for several. The recipe "Use thinking with tools" covers the subject.

**Reasoning kept across turns.** An agent that thinks across tool calls can carry its reasoning from one turn of the conversation into the following turn. The tutorial "Build an agent that thinks across tool calls" demonstrates this with a small inventory agent.